Aisha, a deputy general counsel, has finished her setup interview and is about to open a file for a new acquisition. She wants to know where her answers were saved and whether deal details go in the same place.

The cold-start-interview skill of the corporate-legal plugin, part of Anthropic's claude-for-legal GitHub repository, writes the completed practice profile to:

```
~/.claude/plugins/config/claude-for-legal/corporate-legal/CLAUDE.md
```

Claude is told to use the template at `${CLAUDE_PLUGIN_ROOT}/CLAUDE.md` as the section scaffold and to create parent directories as needed.

Deal details go to a separate file. When the skill is run with `--new-deal`, which skips house setup and applies to the M&A module only, it writes:

```
~/.claude/plugins/config/claude-for-legal/corporate-legal/deals/[code]/deal-context.md
```

Aisha will find her house settings in the first file and the context for her acquisition in the second.